**Passing a version, beta values or a workspace ID when canceling a batch**

A request that cancels a Message Batch in the Claude API can carry a version string, a list of beta values and a workspace ID string, each in its own header and each optional. On the beta Cancel a Message Batch endpoint, the version string goes in `anthropic-version` (for example `2026-10-21`), and the workspace ID goes in `anthropic-workspace-id`. The one header typed as an array rather than a string, holding `AnthropicBeta` values, is `anthropic-beta`.